Suppose a prompt variant scores 0.74 in a hillclimb eval, but its difference from the baseline is not significant. The report marks such a score visually: it appears greyed out with the badge "within noise". The trigger is a boolean set to `false`.

```json
{ "score": 0.74, "ci_lo": 0.66, "ci_hi": 0.82, "n": 120, "significant": false }
```

This object is a `SplitScore` in the hillclimb state schema (v2). Apart from `score`, its fields `ci_lo`, `ci_hi`, `n` and `significant` are all optional.